**Worked example: predicting five Claude API requests by effort and thinking setting**

The `output_config.effort` parameter has five levels: `low`, `medium`, `high`, `xhigh`, and `max`. The `thinking` parameter configures extended thinking. Each case below combines them on a specific model.

**Case A: Claude Opus 5, neither field set.** Adaptive thinking runs, because this model has thinking on by default, and effort is `high`. The same bare request on Opus 4.8 or Opus 4.7 would involve no thinking.

**Case B: Claude Opus 5.6, neither field set.** Adaptive thinking runs at `medium`, the default that Opus 5.6 shares with Claude Sonnet 5.6 and Claude Opus 5.5. Effort is the depth control on those models, so getting the `high` level takes `output_config: { effort: "high" }`.

**Case C: Claude Opus 5, `{ type: "disabled" }`, effort `medium`.** The request is accepted, since `medium` falls within "`high` or lower."

**Case D: Claude Opus 5, `{ type: "disabled" }`, effort `max`.** The API returns a 400, and `xhigh` would get the same result.

**Case E: Claude Opus 5.6 in TypeScript, with summarized display.**

```typescript
const response = await client.messages.create({
  model: "claude-opus-5-6",
  max_tokens: 16000,
  thinking: { type: "adaptive", display: "summarized" },
  output_config: { effort: "high" },
  messages: [{ role: "user", content: "What is 27 * 453?" }],
});

for (const block of response.content) {
  if (block.type === "thinking") console.log(block.thinking);
  else if (block.type === "text") console.log(block.text);
}
```

This request is valid and asks for readable thinking text. Without `display: "summarized"`, `block.thinking` would be empty, because display is omitted by default on Opus 4.7+, Sonnet 5+, Fable 5/5.1/5.2, and Mythos 5/5.1/5.2.